The `/runbook` skill in Anthropic's Operations plugin gives Claude two extra instructions when a knowledge base connector is connected. The skill refers to this kind of tool with the placeholder `~~knowledge base`. First, Claude is to search for existing runbooks so that it can update one rather than create a runbook from scratch. Second, it is to publish the completed runbook to the ops wiki. Both instructions apply only if the connector is in place.